**Can I tell from the API what's inside a plugin version and who made it?**

An example response from the Get Plugin Version endpoint of the Claude Plugins API (available to Claude Enterprise organizations only) shows both, in the `components` and `created_by` fields:

```json
{
  "components": [
    {
      "description": "description",
      "name": "review-pr",
      "type": "skill"
    }
  ],
  "created_by": {
    "email_address": "user@example.com",
    "type": "user_actor",
    "user_id": "user_01WxYzAbCdEfGhJkMnPqRsTu"
  }
}
```

`components` is an array, and the entry here carries `name`, `description` and `type`; it is a component named "review-pr" of type "skill". `created_by` is an object whose `type` is "user_actor" in this example, alongside a `user_id` and an `email_address`. Request it with `GET /v1/organizations/plugins/{plugin_id}/versions/{version}`.